# Design Note: Provider Onboarding Checks with Claude's NPI Registry Connector

**Context.** A health system's administrators maintain a provider directory and review each provider before onboarding, contracting or referral. Claude's NPI Registry connector gives Claude access to the CMS NPPES registry, where US healthcare providers are identified by a National Provider Identifier (NPI).

**Where the connector fits.** Healthcare administrators can use it to verify credentials, validate billing information and keep directories accurate. Compliance officers can review the license numbers and states on a record, validate NPIs for regulatory submissions and audit provider enrollment data. A typical request is "Validate NPI 1043248818 and show me their credentials and specialty". The same workflow covers practice location, and it extends to finding US clinical trial investigators by name and state.

**Nature of the data.** The connector reaches self-reported information from NPPES enrollment records. That includes legal business names, practice locations, NUCC healthcare provider taxonomy classifications, state licensing information, mailing addresses and optional health information exchange endpoints.

**Constraint.** Holding an NPI is not evidence of holding a license. According to a CMS warning, issuing an NPI does not ensure or validate that a provider is licensed or credentialed. License numbers and states reflect what the provider reported.

**Decision.** The onboarding check has two steps. Claude, through the NPI Registry connector, retrieves the registry's credentials, specialty and practice location for the provider. Staff then contact the state licensing board to confirm that the license is active.